Zapia, the AI assistant from BrainLogic, uses Claude for product discovery and purchase assistance in Latin America. A user asks a natural language question about a product, and Claude analyzes the query, accesses product databases and provides personalized recommendations. When the user is ready to buy, Zapia can guide them through the purchase process, answering questions and facilitating the transaction directly in the messaging app. Anthropic's customer case study lists both capabilities.